Only merged work should reach Claude: that is the policy at a hotel-booking widget company, where a GitHub Actions job rewrites help articles with the Claude API after code lands on `main`. The developer's workaround is an `if` check in the workflow file, and she wants Anthropic's side to enforce the limit.

A federation rule in Workload Identity Federation (WIF) does this. It determines which runs can exchange a GitHub identity token for a short-lived Anthropic access token. This example trusts runs on the main branch:

```json
{
  "name": "gha-main",
  "issuer_id": "fdis_...",
  "match": {
    "subject_prefix": "repo:your-org/your-repo:ref:refs/heads/main",
    "audience": "https://api.anthropic.com",
    "claims": {
      "repository_owner": "your-org"
    }
  },
  "target": {
    "type": "service_account",
    "service_account_id": "svac_..."
  },
  "workspace_id": "wrkspc_...",
  "oauth_scope": "workspace:developer",
  "token_lifetime_seconds": 600
}
```

The `match` block covers the subject prefix, the audience and the repository owner, while `target` names a service account. The values can go into the Claude Console wizard or the Admin API. A rule should match only the runs the team intends to trust.